**Pull request targets in anthropic-sdk-python**

Pull requests for anthropic-sdk-python target the repository's default branch. In the public repository that branch is `main`, but elsewhere its name shouldn't be assumed, and this command shows it:

```sh
gh repo view --json defaultBranchRef
```

An unreleased API feature has its own branch, and hand-written work for that feature targets it instead of the default branch. Those feature branches get force-pushed, so the repository's CLAUDE.md says to rebase like this:

```sh
git rebase --onto <new-base> <old-base-sha>
```